So that a reader can drill down quickly from a one-slide summary of recent funding rounds, each deal shown on the slide is linked to its S&P Global Capital IQ profile. Those deal links appear alongside valuation data and key takeaways. This is the output specified by funding-digest, a skill of the partner-built S&P Global plugin kept in Anthropic's anthropics/financial-services repository.